**Q: Which header turns on task budgets?**

Send `task-budgets-2026-03-13`. That beta header is required whenever you use task budgets, the beta Messages API feature that gives Claude an advisory token budget for a full agentic loop. In the Anthropic Python SDK, pass it in the `betas` list on the beta client, next to the `task_budget` object in `output_config`:

```python
client = anthropic.Anthropic()

with client.beta.messages.stream(
    model="claude-opus-5-6",
    max_tokens=128000,
    output_config={"task_budget": {"type": "tokens", "total": 64000}},
    messages=[
        {"role": "user", "content": "Review the codebase and propose a refactor plan."}
    ],
    betas=["task-budgets-2026-03-13"],
) as stream:
    response = stream.get_final_message()
```

The header is one of two requirements. The request must also name a model that supports task budgets on your platform, such as Claude Opus 5.6 on the Claude API.